Wrong totals turn up now and then in a road-trip fuel cost widget. It asks Claude Sonnet 5.6 for a single figure, ending the question with "Number only", and then tacks on the day's fuel price as a separate operator note.

The ordering is the likely culprit. On Claude Sonnet 5.6, a mid-conversation system message (a `role: "system"` entry in the Claude API's `messages[]`) placed right after a question that asks only for a calculation's result can make the model skip thinking and get the answer wrong. The accompanying text belongs in the user message, before the question:

```json
{"role": "user", "content": [
  {"type": "text", "text": "Fuel costs 1.79 per litre today."},
  {"type": "text", "text": "What does a 640 km trip cost at 6.8 litres per 100 km? Number only."}
]}
```

Claude Sonnet 5.6 does support these system messages; this particular placement is the one to avoid.